Participant-minutes for a single Zoom Video SDK session are the sum of every attendee's time, so the calculation needs each person's join and leave time. In the Zoom plugin's billing guide (anthropics/knowledge-work-plugins), one attendee's minutes equal (leave_time − join_time) / 1000 / 60 on `Date` objects, rounded to two decimals before being added up. The times come from the session's participants endpoint, requested with a `page_size` of 300 inside `getSessionParticipants`.

```javascript
const response = await axios.get(
  `https://api.zoom.us/v2/videosdk/sessions/${sessionId}/participants`,
  {
    params: { page_size: 300 },
    headers: { 'Authorization': `Bearer ${accessToken}` }
  }
);
```